Count the calls, then count the answers: in Claude computer use with `computer_toolset_20260801`, the two numbers must be equal. A response with a click and a screenshot requires two `tool_result` blocks in the following `user` message, each carrying the matching call's `id` as its `tool_use_id`. A handler that looks only at the first `tool_use` block would send one result and leave the screenshot unanswered. The Messages API refuses that follow-up request with an `invalid_request_error`.